When Claude's message to a subagent in Claude Code is refused with word that the agent was cancelled, the cause is that you stopped the subagent yourself, either with `x` in `/tasks` or through an SDK `stop_task` request. Such a subagent doesn't resume automatically. To revive it, type into its transcript, which works as long as the subagent panel still shows its row. Doing so restores Claude's ability to auto-resume it with later messages.